`ZOOM_VERIFICATION_TOKEN` is marked "Legacy only" in the webhooks reference of the Zoom plugin, a partner-built Claude plugin in the anthropics/knowledge-work-plugins repository. The variable is used for legacy endpoint verification, and its value comes from a legacy Marketplace field found in older app configurations. For current implementations, the reference says to prefer `ZOOM_WEBHOOK_SECRET`, which holds the Secret Token.